# Code Review: Reading Capability Flags from Claude's Get a Model Response

**Context.** A shell script saves the response of the Claude API's beta Get a Model endpoint (`GET /v1/models/{model_id}`) to `model.json` and checks it with `jq`.

```bash
jq '.capabilities.effort' model.json
jq '.capabilities.thinking.adaptive.supported' model.json
jq '.capabilities.web_search.supported' model.json
```

**Line 1.** This prints an object, not a yes-or-no answer. In the endpoint's example response, every key under `capabilities` holds an object with a `supported` boolean: `async_tools`, `batch`, `citations`, `code_execution`, `compaction`, `context_management`, `effort`, `image_input`, `pdf_input`, `server_tools`, `structured_outputs` and `thinking`. `effort` has its own `supported` flag and a separate one for each level: `low`, `medium`, `high`, `xhigh` and `max`. The script later relies on `xhigh`, so it should read that level's flag.

**Line 2.** The path skips a step. Thinking types sit under `capabilities.thinking.types`, where the example lists `adaptive`, `between_tools`, `disabled` and `enabled`.

**Line 3.** `web_search` is not a direct child of `capabilities` in the example. It appears under `server_tools`, next to `code_execution`.

**Corrected version:**

```bash
jq '.capabilities.effort.xhigh.supported' model.json
jq '.capabilities.thinking.types.adaptive.supported' model.json
jq '.capabilities.server_tools.web_search.supported' model.json
```

**For follow-up checks.** Two more keys nest in the same way. `compaction` contains `summarize`, and `context_management` contains `clear_thinking_20251015`, `clear_tool_uses_20250919` and `compact_20260112`. Each of these entries has a `supported` flag.